A recipe app's developer wants its agent to search only one cooking site. The pages found there often link out to ingredient suppliers, though, and the agent should be able to open those links, apart from an advertising host.

Claude Managed Agents (beta header `managed-agents-2026-04-01`) handles this without a compromise, because `web_search` and `web_fetch` do not share a domain list. Each tool has its own entry in the agent toolset's `configs`, and each entry carries its own restriction. Search can use `allowed_domains`, which names the only reachable hosts, while fetch uses `blocked_domains`, which names hosts that are never reachable.

The toolset in Python:

```python
{
    "type": "agent_toolset_20260401",
    "configs": [
        {"name": "web_search", "allowed_domains": ["recipes.example.com"]},
        {"name": "web_fetch", "blocked_domains": ["ads.example.com"]},
    ],
}
```

Searching stays narrow, and this fetch list excludes only the ad host.